**I'm new to this and my gadget only shows Claude status messages, with nowhere to store files. What should it do if someone drops a folder on the Hardware Buddy window anyway?**

Stay silent when `char_begin` arrives. That command is how the Claude desktop app opens a folder push, the transfer of a dropped folder's files to a Hardware Buddy device over Bluetooth LE. A device that accepts the push replies with `{"ack":"char_begin","ok":true}`. A device that doesn't want pushed files leaves out that acknowledgement. The desktop app then times out after a few seconds and tells the user that the push failed.